To prevent data loss, Anthropic changed Claude Code's config backups so that each carries a timestamp and the 5 most recent are kept in rotation. Two permission changes shipped with it: a rule written like `Bash(*)` is accepted and counts the same as `Bash`, and a background agent asks for tool permissions before it launches. The release of the agentic coding tool containing all three is 2.1.20.